Revocation of a connect token disconnects an install of the tunnel stack that uses the token, so it comes last when you replace the token of a Claude Enterprise MCP tunnel. The connect token is the credential the tunnel client reads at startup. When you ask an Owner for a new one, also ask them to leave the old token active. The Owner revokes it after every install has been switched and none uses it anymore.